**Six hundred manuals and no orchestration code**

An HVAC parts distributor wants every installation manual it hosts, about six hundred of them, checked for outdated part numbers. One conversation cannot hold them all, and the developer dreads writing the code that slices, dispatches and merges.

Dynamic workflows in Claude Managed Agents (beta) is meant for work too large for one conversation, such as a review of hundreds of documents. The developer does not write the orchestrating program. That job belongs to the agent that the session runs, which is the agent on the primary thread. It writes a workflow: a program that runs other agents, collects what each returns and combines the results.

The developer's part is to describe the work: "Check each manual against the current parts list and report every outdated number." The agent writes the workflow for that description.